The setup component of the Claude Enterprise MCP tunnel stack runs on each full sync in Argo CD. Two conditions stop it from running: the chart value `setup.skip` is `true`, or you use your own server certificate. When the component runs, it stores the certificates in a Kubernetes Secret that has the same name as the Argo CD Application.